The harness is the developer's code that handles the tool calls Claude emits in an agent built on the Claude API. Claude has no knowledge of the application's security boundary, its approval policy or its UX surface. What the harness receives is the tool call, so the shape of that call determines what the harness is able to do with it.